Three notes within "The JSON is cut off", the Claude API's troubleshooting entry for truncated structured outputs, describe only models later than Claude 5.5. The first is about leaving room for twice the output. The second is about output that the response doesn't return, and the third is about stopping before the limit. None of the three describes Claude Mythos Preview or models with a version number of 5.5 or lower, a group that includes Claude Sonnet 5.5 and Claude Fable 5.2.